**`if` and `override` conditions that read a classifier**

An `if` condition is how a Claude Approvals rule comes to depend on a classifier's answer. You can write the classifier's name in the rule's own `if`, or in the `if` of an `override` on that rule, as in `if: "repo/change_risk = low"`. Put the strict verdict on the rule itself. A classifier run can end with no answer, and in that case the rule's verdict is the one that applies. Claude Approvals is in public beta for organizations on Team and Enterprise plans.